**Claude Cowork and the conversational pattern: a comparison**

Anthropic's Claude Cowork product guide introduces Claude Cowork by setting it against the way most AI tools operate. The guide calls those tools conversational, and it describes their pattern in three steps: a person types a question into a chat window, the tool replies with an answer, and the person then does whatever is needed to make that answer useful. The finished item might be a deck, a doc, a spreadsheet or a sent email, and in the conversational pattern producing it remains the user's job.

Claude Cowork, in the guide's words, is "built for the work, not just the answer." The difference shows in three areas.

*Files.* In the conversational pattern, the answer arrives in the chat and the user carries it into a document. Claude Cowork is a version of Claude that reads and writes files on the user's computer.

*Apps.* With a conversational tool, sending the email is a step the user takes afterward. Claude Cowork uses the work apps that the user has connected.

*Scope.* A chat exchange ends when the answer is delivered. Claude Cowork runs multi-step tasks on the user's behalf.

The contrast matters most to the readers the guide addresses. It names analysts, PMs, operators, researchers, marketers and recruiters, and then widens the audience to anyone else whose day is spent moving information between systems. That description overlaps with the step the guide says conversational tools leave undone, which is getting an answer out of a chat window and into a finished deck, doc, spreadsheet or email.